A custom skill for Claude has to declare what it is called and what it does. The identifier can run to 64 characters and must be lowercase alphanumeric with hyphens, which makes a value like `brand-guidelines` valid and `Brand Guidelines` invalid. The short explanation of the skill's purpose can run to 1024 characters. These two mandatory values are the `name` and `description` fields, and they belong in the YAML frontmatter of `SKILL.md`.